Preserving work is a routine need for an agent built on Claude. An archive of a folder comes from `tar -czf backup.tar.gz ./data`, and a commit comes from `git status && git add . && git commit -m "message"`. When an agent workflow runs for a long time, Git can provide checkpoints to recover from. Claude asks for both kinds of command with the bash tool, and the developer's application executes them.